**Q: I assumed Asset Balances V2 in TRES Finance does everything the original does. Can I use it to pull last quarter's balances for the board?**

No, not for past dates. Asset Balances V2 (API type `RAW_BALANCES_V2`) does not support Time Capsule, the option that reconstructs balances at a past date. For historical lookups, the TRES Finance report catalog points to Asset Balances with Time Capsule or to the commit-based Archives report. V2 has the same underlying data as Asset Balances in a cleaner layout, with three tabs: Asset Balances - PT, Cost Basis and raw_data. It suits board/executive reporting, cost basis summaries by asset class and sharing with external parties.